With a customer pressing for a price, a buyer named Priya holds two bids while a third supplier is nearly a week late. She asks whether she can compare now or has to wait.

The Claude for Manufacturing plugin's supplier-quote-request skill may run the bid comparison on the bids in hand. The condition is that the comparison itself states when a supplier has not responded, giving the count, the name and the lateness: "2 of 3 bids; Example Metalworks has not responded, 6 days past the 28 Oct due date".

Running the comparison early settles nothing on her behalf. The skill drafts, tracks and compares but never awards, so the decision stays Priya's, including whether to wait for the missing bid. The event stays open until she closes it or records a decision.